**The ServiceNow connector for Claude: an overview**

Among the listings in the Claude marketplace is a connector named ServiceNow, summarized in one line: "Trigger, automate, and orchestrate enterprise workflows." It connects a user to ServiceNow directly in Claude, and the connection is made via ServiceNow Action Fabric.

According to the listing, the work that the connector runs is cross-departmental. Five areas are named, which are IT, HR, Customer Service, Security and Risk, and the list ends with "and more," so those five are not the full range. The listing calls these workflows and actions "governed," and it states that they run while respecting the ServiceNow permissions and security controls that the user already has.

The listing also describes two kinds of MCP Servers that can be used with the connector. The first kind is offered out of the box: these servers are domain specific, and ServiceNow App teams build them. The second kind is custom. Users build their own ServiceNow MCP Servers, using the platform capabilities that their teams use today. What separates the two is who does the building, which is ServiceNow App teams for the ready-made servers and the users themselves for the custom ones.